The operations lead of a publishing house wants a morning chat message with an overview of the company's Claude activity. Hana, the developer who owns the Go bot that posts it, has been typing the figures in by hand.

Hana can fetch the overview with the organization analytics summaries in the Anthropic Go SDK. The beta method is `client.Beta.Organization.Analytics.Summaries.List`, and it calls GET /v1/organizations/analytics/summaries.

```go
// client is the SDK client, ctx is a context.Context
// query is an anthropic.BetaOrganizationAnalyticsSummaryListParams
summaries, err := client.Beta.Organization.Analytics.Summaries.List(ctx, query)
```

The value `summaries` has the type `*pagination.PageCursor[anthropic.BetaAnalyticsSingleDayActivitySummary]`, a paginated result whose items are single-day activity summaries. The spelling differs between the names: the resource is the plural `Summaries`, while the params type uses the singular, `BetaOrganizationAnalyticsSummaryListParams`.